Months after a head of data at a subscription meal company published official metric definitions, marketing and operations have quietly built their own versions again. He wants to know how to make the official ones stick.

Anthropic's data team, writing in "How Anthropic enables self-service data analytics with Claude" (June 3, 2026), found that data foundations for analytics agents only hold when canonical models and metric definitions are enforced in three ways. Tooling structurally routes the agent to them first. CI, the automated checks on code changes, makes changes that bypass them fail review. A mandate requires downstream teams to build on the governed layer or explain why not.

In the team's view, governance without enforcement quickly decays back to the multiple-candidates problem, in which several plausible datasets compete for the same concept.